Most Python code that talks to the Claude API should let the Anthropic SDK find credentials in the environment, by calling `anthropic.Anthropic()` with an empty argument list. The exception is a program that has to inject one specific key into the client it builds. For that situation only, the constructor accepts the key as a keyword argument named `api_key`:

```python
client = anthropic.Anthropic(api_key="your-api-key")
```